A wedding photographer needs a travel laptop. She has copied numbers from four product pages onto a sticky note, yet the figures alone have not told her which machine to buy.

Claude in Chrome, the browser extension available to paid plan subscribers, produces more than raw numbers. From the product pages open in her tabs, it drafts a Google Doc comparison that highlights which product wins each category, such as price, processor, RAM, storage, screen, battery and weight. Claude also gives a quick recommendation, which can separate priorities: one pick if portability matters most, another for the best performance and battery regardless of price.

She logs into Google Docs, opens the laptop pages in separate tabs, names the specs she cares about, and ends her request with "Let me know which one wins on each category."